After a rebrand, a product designer at a small software firm needs the company's Vaadin application to use new colors and a different typeface. He knows what the result should look like but has not written the theme's CSS before. The `aura-theme` skill, part of the Vaadin Skills plugin for Claude, fits this job: it generates and customizes CSS configurations for the Vaadin Aura theme. The skill is meant for requests in which a user wants to create a new theme, adjust visual styles, customize a design system, pick colors or change typography. His two needs, colors and typography, are both on that list. With Vaadin Skills added to Claude, he can describe the palette and type he wants, and `aura-theme` is the skill intended to produce the Aura CSS configuration.